Imagine a Claude API support agent whose async lookup tool is still working when its message thread hits the compaction trigger. Safeguards block the summary, so the `compaction` block has `null` content and `stop_reason` is `"refusal"`. The recovery has to preserve the unfinished call. Send the entire conversation and omit the `thread` field. This route is also open for any missing summary from threshold compaction (beta, `compact_20260112` edit), and unlike a thread request, it lets you supply `instructions`.